**Deciding where Auto mode appears in Claude Desktop on 3P**

With no configuration at all, Claude Desktop on 3P offers Auto mode (classifier review of Claude's actions, on a supporting model) in Code sessions. A new Code session begins in it, except when the user has already picked a different mode or Claude Code's `permissions.defaultMode` applies. An administrator who wants tasks in the Claude tab to offer it too, or who wants it gone from both tabs, uses a single key: `autoModeEnabled`, set to `true` to add tasks or to `false` to remove the mode from the two tabs.